Sofia, a sales operations analyst, has just watched her admin save the Gong credentials. She wants to announce the feature to forty account executives, but first she needs a quick way to confirm that Claude can actually see Gong, without guessing at a question about a particular deal.

Claude Tag has a simple check for the Gong connector. In a channel where the connector is on, Sofia starts a new thread and asks:

```text
@Claude what can you access from this channel?
```

Gong appears in the list once the connector is live. Both conditions matter: the channel must be one where the connector is on, and the thread should be new. New threads pick up the connector on their own, whereas in an existing thread she would need to ask Claude to use Gong by name.